**Once thinking is off, old thinking blocks in the history are free, right? Nothing is being reasoned anymore.**

They aren't free. On the Claude Messages API, thinking blocks kept from earlier turns are still billed as input after you change `thinking.type`, for example to `"disabled"` on Claude Opus 5 or `"between_tools"` on Claude Sonnet 5.5. The switch has a second cost as well: changing `thinking.type` makes cached messages miss the cache. So turning thinking off stops new up-front reasoning, while the kept blocks remain billable and the cached messages are not hit. If you do make the change, make it between turns and not in the middle of a tool loop.